**Retiring a tool after the task's first phase**

A research agent on Claude Fable 5.2 finishes gathering data and should lose its search tool. Deleting that definition from `tools` would invalidate the thinking Claude has already produced and fail the prefix check that models with preserved thinking run. Rewording a tool, adding one, or picking up tools from a newly connected MCP server causes the same trouble. The agent instead resends `tools` unchanged and handles additions and removals in a system message, an entry in `messages` that has `role: "system"`.